A team might reach Claude through Microsoft Foundry, Claude Platform on AWS, Amazon Bedrock, the Anthropic managed or Google managed version of Claude Models on Google Cloud, or the Claude API itself. On any of them, the Messages API can stream brief status lines during Claude's reasoning, for every model that supports the capability. That capability is thinking titles, and its status is beta across all of those platforms. The `bedrock-runtime` endpoint of Amazon Bedrock is a separate case, where a specific list of models applies.